Claude's latest models, in guidance covering current models including Claude 4.6 and later, are extremely effective at working out a task's state from the local filesystem. An agent harness can take advantage of this when a context window is cleared in the middle of a long task. In some cases, a developer may prefer to skip compacting the old context and open a brand new context window instead. The decision is described as choosing between starting fresh and compacting.